An IT administrator at a publishing house has the identifier of one Claude project in front of him. He wants to read everything about it first and then, if his manager agrees, remove it.

Both steps use the same path in the Claude Compliance API, with different HTTP methods. To inspect the project, he sends a GET:

```
GET /v1/compliance/apps/projects/{project_id}
```

This returns detailed information for that specific project as a `ProjectRetrieveResponse`, the object that carries detailed project information for compliance responses. To remove it, he sends a DELETE:

```
DELETE /v1/compliance/apps/projects/{project_id}
```

That call deletes the project for compliance purposes. In each request he replaces `{project_id}` with the project's identifier, so the method alone decides whether he is reading or deleting.